**Why a plugin stopped following its newest version**

An organization-owned Claude Enterprise plugin normally serves its newest version until somebody selects one. If yours no longer does, check whether an administrator chose a version in claude.ai, whether a member's or administrator's publish went through, or whether a script chose a version with the Plugins API's `POST /v1/organizations/plugins/{plugin_id}`. Each of those leaves the plugin pinned for good. You can still move it to another version, or reconfirm the same one, through the same actions, but you cannot return it to the unpinned state. The field to look at is `served_version_pinned`, which reads `true`.